Priya runs platform operations for a logistics company. An automated job that acts as a service account (an identity for software instead of a person) has started behaving differently in one workspace, and she wants to look at that account's membership there directly instead of guessing.

The Claude API has an endpoint for this in its beta organization API: Get Service Account Workspace Member. It retrieves one service account's membership in one workspace. The request is a GET:

```
GET /v1/organizations/workspaces/{workspace_id}/service_accounts/{service_account_id}
```

Priya puts the workspace's ID and the service account's ID into the path and sends the request to `https://api.anthropic.com`. She authenticates with an OAuth access token that carries the `org:admin` scope, since this endpoint does not accept Admin API keys. The response is the membership record for that pair.